Hours in Gusto may arrive as shifts, arrive as timesheets, or be absent altogether, and one field says which. Shifts carrying clock-in, clock-out and breaks are marked `native`. Timesheets are marked `third_party`; their per-day lines come from `get_time_sheet`, given the timesheet's top-level id. When the marker is `none`, hours have to come by spreadsheet instead. That field is `source`, which the payroll-prep skill in Anthropic's Small Business plugin has Claude read first after calling `list_time_records` for the period's start and end.